Alert triage is one of the patterns Anthropic reported among early users of API routines in Claude Code, which are automations triggered by calls to a routine's own endpoint. Datadog is pointed at that endpoint. Claude then pulls the trace, correlates it with recent deployments, and has a draft fix waiting before on-call opens the page. The pattern appeared in the April 14, 2026 announcement of routines.